**One cutoff date for re-pulling November analytics, or several?**

*I heard the Claude Enterprise Analytics API fixed some undercounts around November 23, 2026. I was going to reload everything from the 23rd onward.*

That start date is too late. The three fixes described on November 23, 2026 each reached back to a different UTC day:

- The web search fix applied to data from November 17, 2026.
- The connector user fix applied to data from November 19, 2026.
- The project activity fix applied to data from November 20, 2026, and was scheduled to go live on November 24, 2026.

Counts you had already pulled for those days or later could change, so reload each metric from its own date. Going further back gains nothing, because none of the fixes recounted earlier days.